Success and failure look very different when a GitHub Actions job trades its identity token for Claude API access, but every failure looks alike. A rejected attempt always comes back as `401` `authentication_error` with the fixed text `Authentication failed`, deliberately opaque about which check did not pass. An accepted attempt yields a lifetime in seconds under `expires_in` and a token under `access_token`. Seeing the prefix `sk-ant-oat01-` on that token confirms the Workload Identity Federation (WIF) exchange worked.